`deletion_protection` is read from Terraform state by the Anthropic Terraform provider, and two consequences follow. First, the protection against destroying or replacing a resource survives the deletion of the resource's block. Terraform's own setting doesn't protect the resource after the block is gone:

```hcl
lifecycle { prevent_destroy = true }
```

Second, a single apply can't both switch protection off and destroy the resource, so the two steps need separate applies.